**Does the Remember plugin just dump my raw Claude Code transcripts into a file?**

No. Remember, the continuous-memory plugin for Claude Code, processes a session through a layered pipeline. In the first layer, the session is extracted and filtered. In the next, Claude Haiku summarizes the result into daily buffers, which collect the summarized entries. What lands in a daily buffer is therefore a Haiku-written summary of filtered session content. Later layers keep working on those entries: hourly compression consolidates the ones from the same day, and daily consolidation sorts everything into "recent" and "archive" files.